**Q: I blocked a domain on the Slack page in Claude Tag's admin settings, so it's blocked in every channel no matter what, correct?**

Not necessarily. The **Slack** page is the widest scope, and an allow at a narrower scope, such as a workspace or channel, overrides a wider block. When a domain entry or a connector allows the domain there, Agent Proxy (which forwards or blocks the requests it receives) forwards the requests that the narrower scope allows.

To keep the domain blocked across Slack, check that no workspace or channel allows it. Two allows are easy to miss: a `*` domain entry, and a connector whose allowed websites include the domain. Separately, in an Anthropic-hosted environment, blocks don't apply to Claude's built-in fetch tool.